Extra system prompt steering is usually unnecessary when the model doing the task already consults its advisor model about as often as it should. With the beta advisor tool (type `advisor_20260301`), that is the typical case for Opus executors. The pattern is described for the Opus family generally, whose supported versions for this tool include `claude-opus-4-8` and `claude-opus-5`.